**Irreversible effects, human sign-off and relayed text in Claude Managed Agents**

An email that has been sent can't be recalled. A manager may need to approve a refund before it goes out. A chat message from an end user, passed along to the agent, may be too little on its own to trigger an account closure. These examples match the three cases in which Claude Managed Agents recommends the same setting for a custom tool, a tool run by your application: effects you can't undo, a required human approval, and relayed end-user text that should not suffice. In each, set the tool's `permission_policy` to `always_ask`.